A developer building a contract-drafting agent runs the `ant` CLI in a shell script and sets `ANTHROPIC_AUTH_TOKEN` to one law firm's access token. The usage still lands on the developer's own bill. The shell profile, it turns out, also exports `ANTHROPIC_API_KEY`.

The token comes from Linked billing, part of the Claude Platform OAuth beta, where each linked customer has an OAuth access token that can bill only that customer. When `ANTHROPIC_API_KEY` is set beside that token, two kinds of client send the API key in place of the token: the `ant` CLI, and any Anthropic SDK client that reads the token from `ANTHROPIC_AUTH_TOKEN`.

The fix is to unset `ANTHROPIC_API_KEY` wherever a customer's access token is used, then set `ANTHROPIC_AUTH_TOKEN` to the token for the command.